**Q: An MCP server we connect to switched to a different authorization server. We already have saved client credentials, so can we just keep using them?**

You can't. The 2026-07-28 revision of the Model Context Protocol (MCP) specification clarified, in SEP-2352, that client credentials are bound to the authorization server that issued them. MCP clients MUST NOT reuse them with a different authorization server and MUST re-register when the authorization server changes. The revision also dictates how you store them: persisted credentials MUST be keyed by the issuer identifier, the value that identifies the authorization server. In your case, the client needs a fresh registration with the new authorization server, saved under that server's issuer identifier.